**Q: I remember the Claude for Government Analytics API returning 20 rows per page unless you ask for more. My script sends no `limit` and suddenly gets far bigger pages. Bug?**

It's an intended change, and the figure you remember is the old default. Release 2026.12.02.1 changed the default page size of the Analytics API: a request that sends no `limit` gets up to 1,000 rows a page instead of 20. Because your script omits the parameter, it picked up the new default. If any of its logic assumes 20 rows per page, either update that logic to handle pages of up to 1,000 rows or send `limit` explicitly rather than relying on the default.